Chen's team connects Claude Code to an in-house MCP server, a program that supplies extra tools to Claude. The server exposes a couple dozen tools, and Chen has been writing one permission rule per tool, then adding another each time a colleague ships a new one.

A wildcard rule replaces that list. Claude Code 2.0.70, released December 15, 2025, added wildcard syntax for MCP tool permissions:

```
mcp__server__*
```

The rule allows or denies all tools from a server. The word `server` stands for the MCP server in question, and `*` covers all of its tools. For a server called `inventory`, Chen writes `mcp__inventory__*`. He can use the pattern to allow everything from a server he relies on, or to deny everything from one he wants blocked.